A support lead at a bicycle shop chain looks for last spring's agent session about a disputed order. She remembers it clearly, yet it is missing from the list that the team's internal tool shows. A colleague archived it during a cleanup.

The tool calls List Sessions (`GET /v1/sessions`) in the Claude API's Managed Agents beta, and that endpoint leaves archived sessions out unless asked. The boolean query parameter `include_archived` defaults to false, which excludes them. Setting it to true includes archived sessions in the results:

```bash
curl "https://api.anthropic.com/v1/sessions?include_archived=true" \
    -H 'anthropic-version: 2026-10-21' \
    -H 'anthropic-beta: managed-agents-2026-04-01' \
    -H "Authorization: Bearer $ANTHROPIC_API_KEY"
```

The tool's developer can add a checkbox that sends this parameter, so that the everyday view keeps the default and a search for older work turns it on.